**The path to the resumption token in streamed output**

To continue a streamed Claude turn that paused, code needs the token that sits under `stop_details`, then `resumption`, then `token`, all within an event's `delta`:

```json
"delta": {"stop_reason": "max_tokens", "stop_sequence": null, "stop_details": {"type": "max_tokens", "resumption": {"type": "available", "token": "..."}}}
```

In the Resumable Messages beta, this `delta` belongs to the `message_delta` event. A paused stream can send it after a `content_block_stop` that has `"incomplete": true` and before the closing `message_stop`.